Whether a hand-built request has a JSON body decides how many headers it needs for the Plugins API of a Claude Enterprise organization. Without such a body, as in a plain plugin listing, the request carries `x-api-key` and `anthropic-version: 2026-10-21`. With one, it also carries `content-type: application/json`. These rules apply to requests made directly over HTTP, with neither Anthropic's SDK nor the `ant` CLI involved.